`anthropic-version` specifies the API version for a raw HTTP request to the Claude API. The header is required, and its value is `2026-10-21`. It is separate from the choice of model, which is made by the `model` field in the JSON body. Both appear in this cURL call to the Messages endpoint:

```bash
curl https://api.anthropic.com/v1/messages \
  -H "Content-Type: application/json" \
  -H "x-api-key: $ANTHROPIC_API_KEY" \
  -H "anthropic-version: 2026-10-21" \
  -d '{
    "model": "claude-opus-5-6",
    "max_tokens": 16000,
    "messages": [{"role": "user", "content": "What is 27 * 453?"}]
  }'
```